Lena administers IT for an engineering firm. A project team asks her to hook its in-house tracking tool up to Claude so that staff can draw on it while writing reports in Word and building slides in PowerPoint. They want it switched on today.

A custom connector fits the request. Connectors link external tools to give Claude context beyond the open file or email, and the Claude for M365 add-ins (Excel, PowerPoint, Word, and Outlook) can use custom connectors that an organization has enabled when people sign in directly with their Claude account.

Custom connectors can introduce security risks, however. Before enabling one, Lena should review the support article "Get started with custom connectors using remote MCP" at https://support.claude.com/en/articles/11175166-get-started-with-custom-connectors-using-remote-mcp, which gives guidance on what to consider.